**Checklist for answering a skipped browser call**

*What must the reply to an unexecuted browser action contain? Short list, please.*

Three things, when you use the beta browser toolset in the Anthropic Python or TypeScript SDK and run the loop yourself:

1. `is_error` is set to true.
2. `toolset_name` is copied from the skipped call.
3. The content is the exact text that the browser use tool requires: `Not executed: an earlier action in this turn failed.`

A skipped call is one that comes after a failed call in the same turn, since the browser use tool requires stopping at the first failure. The wording is fixed, so store it in a constant and don't paraphrase it:

```python
NOT_EXECUTED = "Not executed: an earlier action in this turn failed."
```

The block also has `type` set to `tool_result` and the call's ID in `tool_use_id`.